**Q: Okay, slightly random question from someone who shops online far too much: I saw that J.Crew has some sort of AI styling helper. What is it called, and what's different about it?**

It's called Style Advisor, and it uses Claude. Anthropic's Claude enterprise announcements page carried an article about it dated Nov 12, 2026, "J.Crew brings its signature approach to styling to life with Claude", which described Style Advisor as new at that time. According to that article, Style Advisor offers a more personalized way to shop online. The difference it singled out is that shoppers get complete looks instead of individual products.